# Questions administrators ask after saving an EFS workspace

These answers apply to Enterprise Frontier Safeguards (EFS), which is in beta, on Claude Models on Google Cloud (Anthropic managed). EFS is turned on per workspace and applies to all models used in it.

**I selected my bucket and saved. Is Sealed Safety Data already going there?**
Not necessarily. Sealed Safety Data is the data directed by the workspace's **Sealed Safety Data storage** setting, and it might land in Anthropic-managed storage until the bucket selection takes effect. During that period, the workspace should receive only test requests that hold nothing sensitive.

**We have a Legacy Zero Data Retention (ZDR) arrangement. Does that remove the concern?**
No. The same possibility exists for organizations with Legacy ZDR, so they follow the same test-only rule.

**Which workspace ID belongs in our requests?**
The ID of the new EFS workspace. Put it in the test requests, and keep it in each later request that you want EFS to cover.

**Our bucket already receives data from a different workspace, and fresh objects keep showing up. Can we go live?**
Those objects don't show that the change for the new workspace took effect. Ask your Anthropic account team before sending real traffic.

**Where do I see whether Safety Cases and Transcripts are set to use our bucket?**
Open the Workspaces page in the Claude Console, select the workspace, and read **Cases, transcripts** under **Data retention**. Your bucket should be listed. A missing entry, or any other value, means contacting your Anthropic account team before real requests go to the workspace. The setting matters because reviewing Safety Cases is your team's job under EFS, with 7 days to respond from the time Anthropic sends one.